**Q: My manager wants an ETA on our Enterprise Frontier Safeguards decision. Do I ask the vendor that sent us the link?**

Look at the application's page in Anthropic's Verification Portal instead. It shows when to expect a decision, and it lists anything that you need to answer or try again, so it's worth checking during the review. Reviews can take several weeks. The decision itself comes from Anthropic by email.

Tell your manager that the wait is usable time. If your company plans to use Enterprise Frontier Safeguards (EFS, in beta), begin preparing for the program requirements now: they can take time to meet, and you have to confirm them in the portal before EFS can be turned on.